**Briefing: Anthropic's Cowork security and compliance webinar for wealth management firms**

*Event.* Anthropic scheduled a webinar called "Claude for Financial Advisors: Your Cowork Security and Compliance Questions, Answered" for October 20, 2026, at 9:00 AM PT.

*Audience.* The session was aimed at wealth management firms whose advisors want to use Claude for Financial Advisors. The announcement spoke to those firms directly, opening with the sentence "Your advisors want to use Claude for Financial Advisors."

*Rationale.* Anthropic placed the session at a specific moment in a firm's adoption of the product: the period before the firm turns on Cowork and connects it to its CRM (customer relationship management), custodian and portfolio systems. In Anthropic's description, a firm at that stage needs exact knowledge of three things. The first is how client data is handled, the second is what the firm's admins control, and the third is how the product fits the firm's compliance obligations.

*Origin.* This webinar followed the launch webinar for Claude for Financial Advisors. After that earlier event, Anthropic compiled the security and compliance questions that wealth management firms had asked it most, and those questions became the material for the October 20 session.

*Speaker and format.* The featured speaker was Dor Fledel, listed as "Product @ Anthropic." The announced format had two parts. Fledel would answer the compiled questions one by one, and he or she attending on behalf of a firm could then put questions to Fledel live.